**Giving the nightly job two workspaces, not nine**

A hotel group's review-summarizing job signs in under a federation rule that's enabled in all nine workspaces. It only needs the analytics and staging ones.

With the Anthropic Terraform provider, change two arguments of the `anthropic_federation_rule` in a single apply:

```hcl
resource "anthropic_federation_rule" "nightly" {
  # existing arguments stay as they are
  applies_to_all_workspaces = false
  workspace_id              = "wrkspc_00000000000000000000000"
}
```

The rule's own `workspace_id` enables it in one workspace, here analytics. For staging, declare an `anthropic_federation_rule_workspace`; each such resource enables the rule in one more workspace.

After the apply, the rule is enabled only in the workspaces on its `workspace_ids` list. That list can hold more than the workspace you set, so read it afterward and compare it with the two that the job needs.